To stop an agent in Claude Managed Agents (beta) from consulting an advisor model, dropping the setting from the next update isn't enough. Once an agent has the `multiagent_20261001` type, updates preserve the stored value of whatever they leave out, so the advisor would stay. That behavior also spares the developer from repeating the `subagents` and `workflows` settings. Removal takes an explicit value: update the agent with `"advisor": {"type": "disabled"}` inside `multiagent`.